**Allow entries with a method list in Claude Tag**

An allow entry, a Bundle's domain entry that lets matching requests through, can pass only selected HTTP methods to a host. In the Claude Tag API (beta, Claude Enterprise only), name the host in `hosts` and put the chosen methods in `methods`:

```json
{
  "match": {"hosts": ["example.com"], "methods": ["GET", "POST"]},
  "action": {"type": "allow"}
}
```

Methods missing from the list still go through if a Bundle credential or another allow entry matches them.